`commonroom_get_catalog` is the first call the Common Room roi-attribution skill makes when finding outcome data. Its response is large, so the skill extracts only the `objectTypeId` values, which look like `cot_…`, for the Opportunity object ("CRM Opportunity records"), the Account ("CRM Account records") and any "Opportunity Contact Role" junction. Event or Task objects, if present, are treated as meeting candidates. Without an Opportunity object the skill stops, since Salesforce opportunities aren't mapped.